Writing a travel assistant in Go, Amara already has a struct for her weather lookup's arguments and dislikes describing the same fields a second time in JSON for Claude.

The Anthropic Go SDK's `toolrunner.NewBetaToolFromJSONSchema` is the recommended and easiest way to define a tool, and it avoids that duplication. It generates the schema automatically from the handler's input struct, reading `jsonschema` tags for required fields, descriptions and enum values. It takes a name, a description and a handler, and returns the tool together with an error.

```go
type GetWeatherInput struct {
	City  string `json:"city" jsonschema:"required,description=The city name"`
	Units string `json:"units,omitempty" jsonschema:"enum=celsius,enum=fahrenheit,description=Temperature units"`
}

weatherTool, err := toolrunner.NewBetaToolFromJSONSchema(
	"get_weather",
	"Get current weather for a city",
	func(ctx context.Context, input GetWeatherInput) (anthropic.BetaToolResultBlockParamContentUnion, error) {
		return anthropic.BetaToolResultBlockParamContentUnion{
			OfText: &anthropic.BetaTextBlockParam{
				Text: fmt.Sprintf("Weather in %s: 72°F, sunny", input.City),
			},
		}, nil
	},
)
```

Here `City` is required, and `Units` is limited to `celsius` or `fahrenheit`.